**Using fewer tokens when generating files with Claude Skills**

Fewer iterations follow from clear instructions, so a specific prompt is one way to optimize tokens in beta Claude API requests that use Skills. Another is producing several files within a single conversation where that is possible. The Claude Cookbook's Skills introduction, a Python notebook dated October 2025, adds a tip about versions: Anthropic skills come automatically optimized when the skill's `version` field is `"latest"`.

```python
{"type": "anthropic", "skill_id": "xlsx", "version": "latest"}
```